**Presenting the user's login when asking for an ID-JAG**

An MCP (Model Context Protocol) client that asks the enterprise identity provider for an Identity Assertion JWT Authorization Grant (ID-JAG) presents what it received at the user's login: an OpenID ID Token or a SAML assertion. A client that uses SAML may first trade its assertion for a Refresh Token and present the Refresh Token in its place. In the token exchange request of the Enterprise-Managed Authorization extension, the token goes in `subject_token` and its type goes in `subject_token_type`.